A Workspace's `external_key_id`, documented in the Anthropic Terraform provider's `anthropic_beta_workspaces` data source, names the customer-managed encryption key (CMEK) configuration that encrypts the Workspace's stored data. The field is write-once. After a key is attached to a Workspace, it cannot be detached and it cannot be replaced. Rotation of key material is still possible: the underlying key is rotated on the cloud KMS, and `external_key_id` stays the same.